**The four-tab spreadsheet in Claude Academy's payroll example**

In Claude Academy's payroll-vendor example, Claude produced a comparison spreadsheet with four tabs. Pricing Comparison broke down monthly costs by component and gave annual totals and cost per employee. Features Matrix showed what each vendor included versus sold as a paid add-on. Contract Terms covered length, cancellation notice, early termination penalties and price lock guarantees. Integration & Support listed QuickBooks and Slack integration, support hours and whether a dedicated rep was provided.